**Two pull request updates, two sessions**

When a pull request is updated twice and both updates match a Claude Code cloud scheduled task's settings, two separate sessions appear, each independent of the other. This is expected: Claude Code opens a fresh session per matching event and never carries an earlier one over to the next event. The mechanism that watches a connected repository and launches these sessions automatically is the task's GitHub trigger, one of the trigger types in this research preview feature.